Running out of purchased seats does not trigger a purchase when someone is invited through the Claude API; the call returns a 400 error instead. While seats remain, each new invite takes one from the lowest tier with availability, and no parameter exists for requesting a different tier. This applies on plans whose members come from a finite pool of purchased seats, and it is how the beta Create Invite endpoint, `POST /v1/organizations/invites`, behaves.